**Textbook passage: model support and the amount of thinking are separate questions**

Developers new to thinking, the Claude Platform feature in which Claude reasons before it answers, often merge two questions. One asks whether a model supports the feature. The other asks how much reasoning a given request receives.

The first question is settled by a list of model IDs, which is easiest to remember by family.

| Family | 5-series | 4-series |
|---|---|---|
| Opus | `claude-opus-5-6`, `claude-opus-5-5`, `claude-opus-5` | `claude-opus-4-8`, `claude-opus-4-7`, `claude-opus-4-6`, `claude-opus-4-5-20251101` |
| Sonnet | `claude-sonnet-5-6`, `claude-sonnet-5-5`, `claude-sonnet-5` | `claude-sonnet-4-6` |
| Haiku | `claude-haiku-5-5` | `claude-haiku-4-5-20251001` |
| Fable | `claude-fable-5-2`, `claude-fable-5-1`, `claude-fable-5` | none listed |
| Mythos | `claude-mythos-5-2`, `claude-mythos-5-1`, `claude-mythos-5` | none listed |

One more supported ID, `claude-mythos-preview`, has no series number. Opus has the most supported models, with seven across the two series, and Haiku has one in each.

The second question has no fixed answer, because Claude determines how much thinking each request needs. Consider Claude Opus 5.6 called through the Messages API with adaptive thinking, which is set as `{"type": "adaptive"}` in the `thinking` parameter. Asked for a single fact, such as the number of centimeters in a meter, it thinks briefly or not at all. Given a tricky bug, it thinks at length. A supported model that answers a simple question with no thinking is therefore behaving as designed, and a test of the feature should use a problem hard enough to call for reasoning.